**Tasks with no recorded ending after a resume**

Sometimes a resumed transcript doesn't record how an earlier background task ended. Claude Code closes such a task as `"stopped"` or `"failed"`, and `task_type` hints at what it was: `"local_agent"` marks a subagent, `"local_workflow"` marks a workflow, and Bash commands and Monitor watches carry no `task_type`. From v0.3.337 of the TypeScript Agent SDK, the `SDKTaskNotificationMessage` labels this case with `reason: "unfinished_at_resume"`.

```typescript
function kind(message: SDKTaskNotificationMessage) {
  if (message.reason !== "unfinished_at_resume") return;
  if (message.task_type === "local_agent") return "subagent";
  if (message.task_type === "local_workflow") return "workflow";
  return "Bash command or Monitor watch";
}
```